A home-made counter inside a car-wash chain's review-reply service increments a database row after each Claude API call, and it misses requests whenever the process restarts. The developer wants dependable daily figures for two workspaces, the divisions that separate projects in a Claude Platform organization.

The Usage and Cost Analytics API tracks usage and costs by workspace. The Python SDK calls it through `client.beta.organization.analytics.usage.list(...)`, in the beta namespace:

```python
import anthropic

client = anthropic.Anthropic()

rows = client.beta.organization.analytics.usage.list(
    starting_at="2026-09-01T00:00:00Z",
    ending_at="2026-09-08T00:00:00Z",
    time_bucket_width="1d",
    workspace_ids=["wrkspc_01JwQvzr7rXLA5AGx3HKfFUJ"],
    group_by=["workspace_id"],
)
```

`starting_at` and `ending_at` take timestamps that bound the period. `time_bucket_width="1d"` produces daily buckets. `workspace_ids` is a list of `wrkspc_` identifiers that selects the workspaces, so the developer adds the second ID there. `group_by=["workspace_id"]` breaks the results down by workspace.